A missed wakeup ends a self-paced `/loop` running in a Claude Code background session. If the session's process exits while the loop is waiting and the wakeup time passes before a new process starts, Claude Code doesn't run that wakeup afterward. Replying to the session, for instance with `keep the loop running`, lets Claude read the notice along with your reply and schedule the next wakeup. A finished loop needs no action. From v2.1.295, Claude Code reports how overdue the wakeup was in a notice that the session restarted after its next `/loop` wakeup was due; earlier versions stopped the loop silently.